**Q: Am I right that people on an AI pilot need real time set aside for it, instead of squeezing it in around their regular jobs?**

A: Yes, that matches Anthropic's Enterprise AI Transformation Guide. Once an organization has aligned on its chosen pilot, the guide advises structuring the pilot team with clear roles and dedicated time commitments. It contrasts this with treating AI as an additional responsibility for resources who are already stretched. The clear roles it has in mind are a pilot lead, technical resources, business users and executive sponsors, each with a defined part in the work.